**One repeated call and three exits from it**

To keep Claude working until it has an answer, a Python script repeats one Claude API call and handles three outcomes. A finished reply gets printed and ends the run. A tool request gets executed, with Claude's response and the results appended to `messages`. Any other outcome gets reported and ends the run too. Given your own `tools` list and `run_tool` function, this is a complete minimal agent loop:

```python
import anthropic

client = anthropic.Anthropic()
messages = [{"role": "user", "content": "What should I wear in Austin today?"}]

while True:
    response = client.messages.create(
        model="claude-sonnet-5", max_tokens=1024, tools=tools, messages=messages
    )
    if response.stop_reason == "end_turn":
        for block in response.content:
            if block.type == "text":
                print(block.text)
        break
    elif response.stop_reason == "tool_use":
        tool_results = [
            {
                "type": "tool_result",
                "tool_use_id": block.id,
                "content": run_tool(block.name, block.input),
            }
            for block in response.content
            if block.type == "tool_use"
        ]
        messages.append({"role": "assistant", "content": response.content})
        messages.append({"role": "user", "content": tool_results})
    else:
        print(f"Stopped early: {response.stop_reason}")
        break
```